**Q: Just checking my understanding: on the Zoom MCP server, listing recordings and reading a recording's resources need different scopes?**

That's right. The Zoom plugin's zoom-mcp skill gives each recording tool its own fix for a missing-scope failure. When `recordings_list` fails that way, add `cloud_recording:read:list_user_recordings`. When `get_recording_resource` fails that way, add `cloud_recording:read:content`.

Scopes are the permissions attached to your Zoom access token, and the name of the failing tool tells you which one to add. The skill's recording-oriented retrieval path calls `recordings_list` and then `get_recording_resource`, and it lists both scopes as prerequisites, so a full run of that path needs the pair.